**RTMS for Zoom Video SDK: credentials and app type**

RTMS for Zoom Video SDK differs from RTMS for meetings in its setup, according to the Zoom plugin's RTMS webhooks reference. It authenticates with the SDK Key/Secret, not an OAuth Client ID/Secret, and it requires a Video SDK App in Zoom Marketplace, not a General App. After the connection is made, the WebSocket protocol is identical to the one used for meetings.